**Resuming a Claude Code conversation filed under its old location**

A Claude Code conversation can leave a worktree or folder and yet stay filed under it. You don't have to work out how to reopen it, because Claude Code supplies the resume command alongside its notice, and running that command picks the conversation up again. The notice reads `This conversation is still filed under the worktree or folder that it left`.